**Diagnosing an idle run before trying to restart it**

Before restarting an idle dynamic workflow run in Claude Managed Agents (beta), a client needs the cause, and the run's idle event names none: the budget and an interrupt both show as `workflow_run.status_idle`. The session usually settles it, since a `stop_reason` of `budget_reached` points to the budget. A session showing `requires_action` needs another test. Either set `usage.list_cost` against the session's budget, or search the threads' events for a `session.thread_status_idle` whose `stop_reason` is `budget_reached`.